The supplier-quote-request skill in Claude for Manufacturing tells Claude to show every ingested bid record in its reply as a summary table, and also to save the full record. The table gives the supplier, the source file, the break prices as quoted, and `fields_missing` under that exact name. The skill's reasoning is that the buyer reads the reply: a record existing only in a file nobody opened has not been shown, and a raw YAML block "is shown but not read."